**Packaging several playbooks for one job in Claude Cowork**

Some jobs need more than one playbook, and those playbooks may in turn rely on connectors and on subagents, the helpers that take on one piece of the work in a separate context. Claude Cowork has a unit that holds all of these parts at once. Each playbook is a skill, and the package that gathers the skills and their dependencies around a job is called a plugin.